**Why `analysis_results` is optional**

Analysis results arrive after variants exist, supplied by an analysis tool or a person who evaluates each one for `trade-study-report`. The claude-for-manufacturing variant manifest therefore makes `analysis_results` optional and places it on each variant's row instead of in a payload of its own. The arrangement follows from what the manifest's producer leaves out: its job ends with the variants and the manifest describing them, since simulation is outside the scope of the `design-space-explore` skill.